Session tracking, in the RTMS lifecycle flow document of the partner-built Zoom plugin for Claude, means keeping a record of which RTMS streams a backend is already connected to. RTMS is the Zoom service that sends audio, video, screen share, transcript and chat data to a backend once a meeting, webinar or session stream starts. The document marks the practice as mandatory in these words: "**CRITICAL**: Track active sessions to prevent duplicate connections!" A backend that tracks its sessions can recognize a stream it has already joined and avoid connecting to it again.